**Q: Is there a short checklist for writing prompts that get good answers from Claude? I'd like something to hand to my team.**

Four principles cover it, and each one supports giving Claude clear and specific instructions:

1. Explain what you are asking for simply and clearly.
2. Put as much context as possible into the prompt, as though the reader had no background knowledge of the subject.
3. Break a complex request down into substeps.
4. Give Claude feedback, which means sending follow-up instructions, offering clarifications, or asking it to rewrite an answer.

The first three shape the prompt before anyone sends it. The fourth applies once Claude has replied and the answer still needs work.